**`--mcp-config` with several files in Claude Code**

The `--mcp-config` flag gained support for multiple config files in Claude Code 1.0.73, released August 11, 2025. These files configure MCP (Model Context Protocol) for Claude Code, and they were listed one after another following the flag:

```
claude --mcp-config file1.json file2.json
```

That release made a second MCP change: pressing Esc cancelled an OAuth authentication flow.